**Q: This copy is obviously not fair use. Why does the claude-for-legal takedown skill still make me go through fair use before it drafts anything?**

The ip-legal plugin's takedown skill relies on *Lenz v. Universal Music Corp.*, 801 F.3d 1126 (9th Cir. 2015). Under that case, as the skill describes it, a copyright holder must consider fair use before sending a DMCA takedown, even if the conclusion is "not fair use." The skill says the gate is not a judgment about fair use. It is a consideration step, one that the sender must take and can later prove they took. For that reason the skill asks for your read on the four fair-use factors and records your answer in the notice file.